Late in a release week, a solo developer making a language-flashcard app with the Claude API hits a question she cannot settle alone. She has read the Quickstart, searched general programming forums, and still has no answer, and there is no teammate to ask.

Anthropic offers two places for questions about Claude. One is the support team, reached at https://support.claude.com/. The other is the Discord community, reached at https://www.anthropic.com/discord. She can bring her question to either address.

Depending on the subject, one of Anthropic's reference pages may also help. Costs, including batch discounts and prompt caching rates, appear at https://platform.claude.com/docs/en/about-claude/pricing. Lifecycle status and retirement commitments for every model appear at https://platform.claude.com/docs/en/about-claude/model-deprecations. Help with setting criteria and picking a model is at https://platform.claude.com/docs/en/about-claude/models/choosing-a-model.